A conversation history sent to Claude's Messages API may contain `tool_use` and `tool_result` blocks from earlier turns. As of February 27, 2025, such a request no longer had to supply `tools`. For cases where Claude must not call any tool at all, that day's release also brought a dedicated setting: the `none` option of the `tool_choice` parameter.